**Q: I'm not an admin, just a member of our team's Slack channel. I assumed only admins could add plugins to Claude Tag. Is that true?**

Not necessarily. A channel member can ask Claude to add a plugin, meaning a packaged set of skills, as long as it's one available to your organization. You can make the request in the channel itself or from the channel's Configure page. The exception is when **Channel member edits** is set to **Block**, which turns this route off.

Asking doesn't add it right away. Claude first proposes the change, and the plugin is added only once someone in that channel selects **Confirm**. Start a new thread afterward, because plugin changes don't reach threads already running.